**We're well under 60 writes a minute, so firing a plugin's org-wide and per-group access settings together should be fine, right?**

Staying under the rate limit doesn't cover this case. In the Claude Enterprise Plugins API, installation-setting writes for the same plugin need to be sent one at a time, a rule that is separate from the rate limits. These are the writes that set or remove who can use the plugin, for example:

```
POST /v1/organizations/plugins/{plugin_id}/installation_settings/{target}
```

When several of them for one plugin arrive at once, some can be answered with `503` and the header `x-should-retry: true`. Those requests are safe to send again after a second or two. Queue the writes per plugin and wait for each response before sending the next.